**Same `jti` showing up in several requests to my MCP gateway from self-hosted Claude Managed Agents. Bug, attack, or expected?**

It is expected. The server signs a new agent identity token (a short-lived JWT naming the agent) for each tool listing or tool call, not for each request. A single listing or call can take several requests, and those carry the same token, so they carry the same `jti` claim.

Configure your MCP server or gateway to accept a repeated `jti` rather than treating the value as single-use, since a single-use rule would refuse legitimate requests partway through a listing or call. The decision to accept should rest on the signature, the `iss`, `aud`, `exp`, `iat`, `typ` and `token_use` checks, and an access rule for `agent_id`.